Raising the barrier at a parking garage takes a call to code that lives in the operator's backend. The developer wants an agent to request it for drivers who lost their ticket, and her first sketch scans the agent's text replies for the phrase "open gate".

A custom tool in Claude Managed Agents replaces that scanning. A custom tool is one that the developer's application runs itself, and the exchange has three steps:

1. The agent emits an `agent.custom_tool_use` event.
2. The application reads that event's `evaluated_permission`.
3. If the call is allowed, the application runs the tool and sends back a `user.custom_tool_result` event.

For the garage, the barrier function executes in step 3 only. The arrival of the event is not enough reason to raise the barrier, because the permission check in step 2 comes first.